Public benchmarks say little about a firm's own research work "because they don't run against our data, our code, or our conventions," according to Frank Corrao, who is Head of Central Equity Quant Research Engineering at his firm. His firm therefore tests agents inside a real checkout of its code, with real market data, on work running from routine data analysis through alpha modeling and portfolio optimization. That firm is the hedge fund Walleye Capital.